A genealogy app's two developers, one on Linux and one on a Mac, are writing a shared start script and need to decide which folder their agent's tools should work in.

For Claude Managed Agents self-hosted sandboxes (beta), the `--workdir` flag of `ant beta:worker poll` sets the worker's working directory. Omit it and the worker uses the current directory. Linux hosts use `/workspace`, where Anthropic's cloud sandboxes keep skills and repositories:

```bash
sudo mkdir -p /workspace && sudo chown "$USER" /workspace
ant beta:worker poll --workdir /workspace
```

On macOS the root volume is read-only, so `/workspace` can't be created. A home-directory folder replaces it:

```bash
mkdir -p ~/workspace
ant beta:worker poll --workdir ~/workspace
```

If the agent uses skills, the Mac developer also adds that folder's full path, printed by `echo ~/workspace`, to the agent's system prompt.